After Claude finishes examining the agents behind his recipe app, a solo founder is unsure what he is supposed to do next. He would like a suggested route and a clear statement of what is wanted from him.

The check-in that closes the audit step in Anthropic's single-agent-loop-kit supplies both. Alongside Found, which holds the verdict table, it has two further parts. Recommend gives the order in which Claude would work the plan, and why. Need asks the person one question: "Are these verdicts right?"

A verdict is the decision recorded for each agent, for example `fold` (it becomes a skill, tools, or both, in the main agent) or `as-tool` (it keeps its own context and is called like a tool). His answer matters because Claude is told not to build on a verdict the person has not seen. The check-in follows the layout in the skill's `SKILL.md`.